**I handle bad requests and rate limits already. What catches the rest, like 500s, and where in the chain does it go?**

Add `except anthropic.APIStatusError as e` after your specific handlers. In the Anthropic Python SDK's error-handling pattern, clauses such as `BadRequestError` and `RateLimitError` come first, and `APIStatusError` follows to deal with the remaining API errors. Inside it, check `e.status_code`: 500 or higher is a server error to retry later, and for anything else `e.message` describes the problem.

```python
try:
    response = client.messages.create(...)
except anthropic.BadRequestError as e:
    print(f"Bad request: {e.message}")
except anthropic.RateLimitError:
    print("Rate limited.")
except anthropic.APIStatusError as e:
    if e.status_code >= 500:
        print(f"Server error ({e.status_code}). Retry later.")
    else:
        print(f"API error: {e.message}")
```